Members can reach Foundry or a gateway from Claude for Microsoft 365 without a token or key to enter, with the add-in handling token renewal and using the work account already active in Office. This requires a Connection page that authenticates through Microsoft Entra ID, whose Entra app the add-in reuses, and a Foundry page needs the resource, tenant ID, and client ID filled in. Microsoft clouds other than the commercial one are excluded, and Office itself must sign in for the add-in. The setup is called Microsoft sign-in.